Prefill is the name for developer-written text in an `assistant` message that comes last in the `messages` of a Claude Messages API request. It sets how a response starts, for example in a fixed format or without a preamble. Claude 4.5 and earlier models accept it unless retired on the platform in use. They continue the prefilled text and return only the continuation, so code joins the prefill and the `text` value. A developer-written `assistant` message elsewhere in `messages` is allowed but isn't a prefill.

```json
"messages": [
  {"role": "user", "content": "What is Latin for ant? (A) Apoidea, (B) Rhopalocera, (C) Formicidae"},
  {"role": "assistant", "content": "The answer is ("}
]
```